A theater company trying an unreleased script-annotation tool raised the default cap that it applies to every connected platform, and requests still fail with 402 `linked_organization_spend_limit_reached`. The tool charges the theater's Claude organization through Claude Platform OAuth linked billing, currently in beta.

Two rules can explain it. First, a cap set on the app's own page under Linked platforms in the Claude Console (platform.claude.com/keys/linked-platforms) replaces the default for all linked platforms. If the theater once set one there, changing the default does nothing for this app, and someone with the Admin or Billing role has to raise the per-app figure.

Second, while an app isn't live, a cap can't go above $50 USD. If the refusal came at $50 USD, it lasts until the next month begins, measured in UTC. The developer should plan the remaining rehearsals of the tool around that date.